**Q: Once it's clear the declines are our own fault, does the oncall-kit card-declines example just say to roll back the risk rule?**

Not in every case. The correlation table in the fictional card-declines triage reference in anthropics/oncall-kit separates two internal causes. When the shop's own risk rejections spike and a risk-rule change falls in the window, that usually means the rule is over-matching, so the responder proposes a rule rollback and routes to @risk-eng. When gateway 5xx errors are mixed with declines and a checkout deploy falls in the window, that usually means the shop's regression is presenting as declines. That case gets handled as the deploy-rollout class instead. Rule rollback belongs only to the first pattern.